# How to Write a Plugin Skill

These steps follow the component schemas of the create-cowork-plugin skill, part of the cowork-plugin-management plugin in Anthropic's anthropics/knowledge-work-plugins repository on GitHub.

**1. Create the file.** Put it at `skills/skill-name/SKILL.md`, replacing `skill-name` with the skill's own name. The format is Markdown with YAML frontmatter.

**2. Fill in the frontmatter.** Give `name` a lowercase, hyphenated value identical to the directory name. Write `description` in the third person and put specific trigger phrases in quotes. Add `metadata` only if you want it, because it is an optional map for pairs such as `version` or `author`. The schemas show this sample:

```yaml
---
name: api-design
description: >
  This skill should be used when the user asks to "design an API",
  "create API endpoints", "review API structure", or needs guidance
  on REST API best practices, endpoint naming, or request/response design.
metadata:
  version: "0.1.0"
---
```

**3. Switch voice for the body.** Below the frontmatter, use imperative or infinitive form. Write "Parse the config file," not "You should parse the config file".

**4. Watch the length.** The body should stay under 3,000 words, and 1,500-2,000 words is the ideal range. Detailed content that would push past this belongs in `references/`.

**5. Add supporting directories beside SKILL.md.** SKILL.md holds the core knowledge and is the required file. Place detailed docs that load on demand in `references/` (for example `patterns.md` or `advanced.md`), working code examples in `examples/` (such as `sample-config.json`), and utility scripts in `scripts/` (such as `validate.sh`).